Suppose a user uploads a picture of a part to a material designer app and wants to know what to make it from. The candidates are metal, polymer, ceramic, composite, elastomer, and wood. A first instinct is to list them all in a single prompt and let Claude pick. A better design gives every material its own request containing that picture and specialized criteria like manufacturing constraints, strength requirements, or temperature resistance, and runs those requests simultaneously. This design is an example of a parallelization workflow.